**What infrastructure do we need before running Claude Code in CI/CD? Our model traffic has to stay on our cloud agreement.**

The AI-native SDLC playbook lists four pieces:

- A CI platform with the claude-code-action installed, or any runner able to call `claude -p`, the command used to run Claude Code non-interactively in a pipeline job.
- Model access.
- MCP servers for your deployment targets.
- A sandbox profile for agent jobs that carries no standing production credentials.

For model access, the API is one route. Since your traffic must remain on your organization's cloud agreement, use Amazon Bedrock, Microsoft Foundry or Vertex AI instead.